A sales deal preparation prompt for Claude has two parts. First it describes the current deal: for example, a mid-market healthcare company of around 180 employees, about $60K, interested in a patient engagement platform but worried about integration and implementation time. Then it states what to learn from similar deals in the connected CRM, such as how long they take, what they usually close at, which issues typically come up, and which reps have handled deals like this one.